**Q: Rewriting the cloudflared service from memory for my Claude MCP tunnel, I used `--url http://mcp-proxy:9000`. What does the quickstart have?**

Both the host and the port differ from yours. The quickstart for MCP tunnels (research preview on Claude Platform) configures `cloudflared` with these two Compose lines:

```yaml
command: tunnel --no-autoupdate run --url http://localhost:8080
network_mode: "service:mcp-proxy"
```

The URL is `http://localhost:8080`, paired with a `network_mode` that names the `mcp-proxy` service. Port 8080 is the one the proxy listens on, set by `listen_addr: ":8080"` in `config/mcp-proxy.yaml`. Port 9000 belongs to the sample MCP server and appears in the proxy's route, `echo: http://hello-mcp:9000`. Remember the `--no-autoupdate` flag as well.